The keys `traceparent`, `tracestate` and `baggage` are the ones that Model Context Protocol (MCP) proposal SEP-414 (created 2025-04-25, Final) names for OpenTelemetry trace context. When that context is propagated through the `_meta` field, the values of these three keys follow the W3C Trace Context and W3C Baggage value formats. A `traceparent` value from the proposal's non-normative example looks like this:

```json
"_meta": {
  "traceparent": "00-0af7651916cd43dd8448eb211c80319c-00f067aa0ba902b7-01"
}
```

SEP-414 records the accepted design; current requirements are in the MCP specification.